**Q: We've got a pile of API keys in our Anthropic org with labels like "test2" and nobody remembers what they're for. Can I give them better names over the API, and how long can a name be?**

You can. Call the Claude API's beta Update API Key endpoint, `POST /v1/organizations/api_keys/{api_key_id}`, once per key and send the `name` body parameter. The name is a string with a minimum length of 1 character and a maximum of 500, so an empty string falls outside the allowed range.

```bash
curl https://api.anthropic.com/v1/organizations/api_keys/$API_KEY_ID \
    -H 'Content-Type: application/json' \
    -H 'anthropic-version: 2026-10-21' \
    -H "Authorization: Bearer $ANTHROPIC_API_KEY" \
    -d '{"name": "Developer Key"}'
```

Here `$API_KEY_ID` is the ID of the key you are renaming.